By default, a self-hosted Claude Managed Agents server serves a browser console for creating agents and running sessions. An operator who wants that page gone makes one edit and then restarts the servers. The edit belongs in the settings file:

```yaml
console:
  serve: false
```

Look at the file first. An existing `console` section only needs `serve: false` added to it, while a file with no such section needs both lines.